**Q: Line item tools in the Verisk XactRestore plugin? Exact names, please.**

Verisk XactRestore, the Claude marketplace plugin that connects Claude to Verisk's XactRestore for natural-language estimating, has seven construction line item tools:

- `SearchConstructionLineItemsCatalog`
- `GetConstructionLineItemPricing`
- `SearchConstructionLineItemsInGroup`
- `AddConstructionLineItemsToEstimate`
- `UpdateConstructionEstimateLineItems`
- `ArchiveConstructionEstimateLineItems`
- `GetConstructionLineItemAvailableActivities`

Two of the names begin with Search, one for the catalog and one for items in a group. Two begin with Get, for pricing and for available activities. The remaining three begin with Add, Update and Archive, and each of those three names refers to an estimate. Together they are seven of the plugin's 18 tools.